**One consultant's Tuesday, through four non-promptable Claude products**

Priya, a consultant, uses four products built on Claude Platform before dinner. She is the end customer of each, and what she can do in them determines whether they count as promptable or non-promptable offerings. All four are non-promptable.

At nine she joins a client call. Afterward a summary of the meeting arrives. The vendor alone wrote the instructions behind that recap, and Priya has no way to add to or change them, so the reason is limited instructions. The recap would be promptable if she could get open-ended output by tailoring the instructions in her own words, prompting edits to the recap, or opening a chat.

At eleven she types into a booking site, "two nights near the convention center, flying out Thursday morning." The site returns hotels and flights from its inventory. Her wording was free, but the result was confined to that inventory, which makes the reason limited output. A retail shopping assistant that returns matching catalog listings is classified on the same ground.

She buys the ticket, and a fraud check runs. Her only action was making a purchase, and the outcome is one of two values, "Approved" or "declined." Among the typical non-promptable examples, this is the single one whose reason is limited instructions and output together.

In the afternoon she asks the airline's support assistant whether she can change her return flight. The answer is drawn only from the airline's flight data, its policies, and her bookings, and it is checked against those sources before she sees it. When she asks for help wording a client email, the assistant declines. Those restricted sources, the check before display, and the refusal of other requests are what make its output limited.